The developer of a market-research assistant moved its tools into her own container and tightened the outbound firewall rules. To her surprise, the agent kept reading web pages from sites that the firewall blocks.

This is how Claude Managed Agents works. A `self_hosted` environment runs bash, file operations and code on infrastructure she controls, but two tools are the exception: `web_search` and `web_fetch` execute on Anthropic's servers in both `cloud` and `self_hosted` environments. Their traffic doesn't originate in her container, so her firewall never sees it.

The control for these tools is in the agent toolset. She has two options there. She can turn `web_search` and `web_fetch` off, or she can keep them and restrict where they reach with `allowed_domains` or `blocked_domains`.